A Claude Team or Enterprise organization that signs its members in through single sign-on (SSO) keeps relying on its existing provisioning settings, just-in-time provisioning included if it has that. Such an organization can't also be made findable to people who sign up with a work email address, because that feature is unavailable while SSO is enabled. Turning SSO off is the required first step for an admin who wants that feature, which is named organization discovery.